A freelance developer named Tomás maintains an internal dashboard for a tutoring company that runs its lessons on Zoom. He has heard there is another way to query Zoom data and is thinking about rewriting every existing API call to use it in one sweep.

The Zoom plugin for Claude, which helps plan, build and debug Zoom integrations, gives him a reason to slow down. Its GraphQL guidance, in the `rest-api` skill's `graphql-queries.md` example, says to "Treat GraphQL as an alternative query surface." It adds a warning: "Not all REST resources are available." A resource that the dashboard reads today through Zoom's REST API may be missing from GraphQL. Before moving anything, Tomás should check each resource he depends on and keep the REST calls for whichever ones GraphQL does not offer.